Priya maintains a Model Context Protocol (MCP) server that runs on a build machine she can reach only over SSH. To see what it offers, she has been pasting hand-written requests into a scratch script and reading the raw output, which is slow and easy to get wrong.

The MCP Inspector's TUI client fits her setup. The TUI is the Inspector's terminal interface, and it gives the same interactive exploration of tools, resources, and prompts as the Inspector's web client. Priya can start it inside her SSH session by passing `--tui` to the Inspector, then browse and try what the server exposes from the keyboard.

A remote host over SSH is one of three cases the TUI is meant for. The other two are a locked-down environment and a simple preference for staying in the terminal.